**To let a Claude Managed Agent query MongoDB Atlas, don't I have to hand the agent my database credential?**

You don't. MongoDB Atlas can be connected to a Claude Managed Agent through three credential-safe data paths:

1. A host-side custom tool, where the agent requests a tool call and your own process runs the `pymongo` query and sends the result back.
2. A self-hosted sandbox.
3. Self-hosted MCP (Model Context Protocol).

In all three, the MongoDB secret stays on your side of the boundary. The Claude Cookbook's fraud-review example (published June 22, 2026) covers these paths using only standard Claude Managed Agents patterns, with no platform-level MongoDB integration required. Its worked run uses host-side custom tools.